**At most 64 hostnames per web search domain list**

Sixty-four entries is the ceiling for a web search domain list on a Managed Agents agent on Amazon Bedrock, and a list with zero entries fails too, so a configuration with no domains to name leaves the field out. An entry may end in a path suffix but carries neither a scheme nor a port, as in "ads.example.com". These rules cover both `allowed_domains` and `blocked_domains` under `web_search` in `anthropic_beta_bedrock_agent`, a resource of the Anthropic Terraform provider.

```terraform
web_search = {
  blocked_domains = ["ads.example.com"]
}
```